**The dispatcher design and its catalog in `system`**

A generic dispatcher tool is one declared tool that fronts many callable tools whose names are written in the system prompt. In that design, adding or removing a callable tool rewrites `system`, which is an edit under the Claude API's preserved thinking (Claude Fable 5.2, Sonnet 5.5+ and others) and invalidates the `thinking` blocks being replayed. Keep the prompt fixed and announce each change in an appended message, for example "You can now call X".